**Q: I'm writing a tool that ingests MCP Registry data. Plan: key records on the remote URL and merge duplicates. Any problem?**

Yes, the URL is the wrong key. Consumers of the MCP Registry (currently in preview) should identify records by server name and version. Several publishers can list the same remote URL, so a URL lookup may match multiple server names, and each one has its own metadata, headers, and template variables.

Drop the merge step as well: do not merge configurations from records that share a URL. Also avoid inferring publisher ownership or endorsement from a shared URL. Two listings that point at one endpoint do not show that the same publisher owns both or that one publisher endorses the other.